**Q: I've used Terraform for years and assumed the dependency graph would handle this: create an `anthropic_workspace`, then put Managed Agents resources in it, all in one apply. Why won't it?**

Resource ordering can't solve it. On the Claude API, the Anthropic Terraform provider authenticates before it plans, and the credential determines the workspace. A single `terraform apply` therefore can't both create the workspace and manage Managed Agents resources inside it. Split the work in two. The first configuration creates the workspace along with a Workload Identity Federation rule for it, which lets a workload exchange its identity token for an access token in that workspace. The second configuration runs with a credential for the new workspace and manages the Managed Agents resources there.